The Java backend of a laundry pickup service handles "not found" and "too many requests" when Claude drafts delivery texts. One evening a malformed request returned a 400, nothing caught it, and the batch stopped.

After the not-found and rate-limit clauses, an Anthropic SDK error chain needs a fallback clause for other HTTP errors. In Java that is `AnthropicServiceException`:

```java
try {
    // Claude API call
} catch (NotFoundException e) {
    // 404
} catch (RateLimitException e) {
    // 429
} catch (AnthropicServiceException e) {
    // other HTTP errors
}
```

The fallback has a different name elsewhere: `APIStatusError` in Python and Ruby, `APIStatusException` in PHP and `AnthropicApiException` in C#. TypeScript uses `APIError`, which must come after the `APIConnectionError` check because that network class is its subclass. In every case the fallback follows the more specific HTTP clauses.